**Questions and answers: agent, identity and environment in a Bedrock session**

These questions concern the example session returned by the beta Archive Session endpoint of Claude Managed Agents on Amazon Bedrock.

*Does the response show which model the agent was configured with?*
Yes. The `agent` field includes a `model` object whose `id` in the example is `us.anthropic.claude-sonnet-5-5`. The same object has `effort`, `inference_geo` and `speed`.

*What else is inside `agent`?*
The field embeds the agent's configuration. Besides `model`, it has `id`, `name`, `description`, the `system` prompt, `mcp_servers`, `multiagent`, `skills`, `tools`, `type` and `version`.

*How are skills and tools written?*
The example skill is an object of type `sandbox_path` whose `path` is `/opt/company-skills`. The example tools entry looks like this:

```json
{
  "configs": [],
  "default_config": {
    "enabled": true,
    "permission_policy": {
      "type": "always_ask"
    }
  },
  "type": "agent_toolset_20260401"
}
```

*Which fields hold AWS identities?*
Two fields do, and both use AWS IAM roles in the example. A `role_actor` object under `created_by` supplies an `arn` and a `role_id`. An `aws_role` object under `execution_identity` supplies a `role_arn`.

*What form does the environment ID take?*
In the example, `environment_id` holds the ARN (Amazon Resource Name) of a Bedrock AgentCore runtime, `arn:aws:bedrock-agentcore:us-east-1:111122223333:runtime/example-sandbox-a1b2c3d4e5`.

*Is the skill path the same as the working directory?*
Not in the example. The `working_directory` field, at the top level of the session, is `/mnt/workspace`, while the skill's path is `/opt/company-skills`.